**Whole streaming flow, start to finish**

*I've found fragments, but could someone show an end-to-end example of streaming with the Claude API in Rust? I already have `client` and `params`.*

There are three steps: open an accumulating stream, print text as events come in, then collect the complete message.

```rust
use std::io::Write;

let mut stream = client.messages().create_stream(params).accumulate().await?;
while let Some(event) = stream.try_next().await? {
    if let Some(text) = event.text_delta() {
        print!("{text}");
        std::io::stdout().flush()?;
    }
}
let message = stream.final_message().await?;
```

`accumulate()` tells the stream to build the final message too. `try_next()` delivers events one by one, `text_delta()` gives the text when an event has some, and `final_message()` returns the finished result. The Rust SDK won't retry once the stream has begun; a mid-stream API error appears as `anthropic::StreamError::Event`.